Scanning a Claude Platform feature page for the word `bedrock-mantle` is the wrong way to learn whether that endpoint supports the feature. Each feature page, reachable through the Features overview, has an Availability section, and the endpoint goes by another name in it. When you are building on Claude in Amazon Bedrock, the entry that answers the question reads "Amazon Bedrock".